**Are groups local to my organization?**

*I'd like to rename and clean up some groups using an Enterprise Admin API key. We're one of several linked Claude Enterprise organizations, and I've been treating the groups as ours alone. Safe?*

That picture is mistaken. Groups are owned by the parent organization, the one that holds your linked organizations, and those linked organizations share them.

The two group scopes act on these shared groups. `read:rbac_groups` reads groups and their members. `write:rbac_groups` creates, renames and deletes groups, and it adds and removes group members. This is why group scopes can reach further than most scopes, which act only on the organization where the key was created. When you rename or delete a group, you're changing something the other linked organizations share.